**Shared shape of computer toolset tool use blocks**

`ComputerDoubleClickToolUseBlock`, `ComputerHoldKeyToolUseBlock`, `ComputerKeyToolUseBlock` and `ComputerLeftClickDragToolUseBlock` are objects in the Claude Messages API, each representing a call to one action of the computer toolset. They are built from the same six fields. `type` is `"tool_use"`, which is also its default. `id` is a string matching `^[a-zA-Z0-9_-]+$`. `caller` is a `ToolUseCaller`. `input` and `name` depend on the action, and `toolset_name` is `"computer"`. The block for `key` illustrates the layout:

```
ComputerKeyToolUseBlock
  type: "tool_use"
  id: string            pattern: ^[a-zA-Z0-9_-]+$
  caller: ToolUseCaller
  input: ComputerKeyInput
  name: "key"
  toolset_name: "computer"
```